**I'm new to cosign. What exactly do I run to confirm that an MCP tunnel release came from Anthropic?**

With cosign 3 or later, run two commands on each Claude Enterprise MCP tunnel artifact: `cosign verify` for the signature and `cosign verify-attestation --type slsaprovenance1` for the provenance. Both take the same identity and issuer flags. This bash script covers the Helm chart and both images. Fill in the digests from the MCP tunnel releases page.

```bash
(
  set -- \
    --certificate-identity-regexp '^https://github\.com/anthropics/(mcp-gateway|tunnel)/\.github/workflows/publish\.yml@refs/heads/main$' \
    --certificate-oidc-issuer https://token.actions.githubusercontent.com
  for REF in \
    us-docker.pkg.dev/anthropic-public-registry/charts/tunnel@<chart-digest> \
    us-docker.pkg.dev/anthropic-public-registry/images/tunnel-gateway@<gateway-digest> \
    us-docker.pkg.dev/anthropic-public-registry/images/tunnel-client@<client-digest>
  do
    cosign verify "$@" "$REF" > /dev/null &&
      cosign verify-attestation --type slsaprovenance1 "$@" "$REF" > /dev/null &&
      echo "Verified $REF" || exit 1
  done
)
```

A release that passes prints three `Verified` lines.